At least 1 hour should pass between applying the unified HIPAA configuration to a Claude Enterprise organization and enabling Claude Code cloud sessions or Remote Control. Administrators don't need to time the wait themselves, because its end is displayed on the **Data and privacy** page in organization settings, in the row named **Unified HIPAA configuration**. The exception is an organization with Zero Data Retention for Claude Code, where that row carries a message that cloud features aren't available yet in place of an end time, and setup starts once the message is gone.